**`approval_required` vs. `workspace_policy_violation` on an EFS bucket attach: same problem?**

No, they point to different blockers. Both can appear in `error.details.error_code` when you use the Admin API to attach an Amazon S3 bucket to a workspace for customer-owned storage under Enterprise Frontier Safeguards (EFS, in beta).

`approval_required` concerns Anthropic's permission: your organization doesn't have Anthropic's approval to turn off Anthropic Human Review, which EFS needs off.

`workspace_policy_violation` concerns your own organization's rules. Its policy refuses the request, for example because the policy requires Anthropic Human Review.

Unless the error's `message` lists changes that were saved, a request that fails with either code changes nothing.